An app built against the Claude API can be using a beta header that its next platform does not list. This comes up with the MCP connector, the beta Messages API feature for calling remote Model Context Protocol (MCP) servers. On Microsoft Foundry and Claude Platform on AWS, the listed choices are `mcp-client-2026-11-21` and `mcp-client-2025-11-20`, so send one of those there. The Claude API and Claude Models on Google Cloud (Anthropic managed) list a third value, and it is the one to replace: `mcp-client-2026-09-15`.